**When we run an MCP tunnel on Claude Platform, what does Anthropic actually take care of?**

Anthropic handles three items in the shared responsibility model for MCP tunnels, the research-preview feature that connects a Claude Platform workspace to private Model Context Protocol (MCP) servers. It runs access control for the tunnel. It validates your CA certificate before it connects to your proxy, the routing component running inside your network. And it ensures that Claude sends requests only to tunnels your organization owns. Operational work such as protecting tunnel tokens and TLS private keys, renewing the server certificate, and setting up OAuth on each MCP server falls to your organization.